**What the Rivet SDK skill took from the samples**

The Rivet SDK skill, in the partner-built Zoom plugin for Claude, incorporated three additions after validating the Zoom Rivet sample repositories:

- Multi-module port segregation and webhook endpoint mapping.
- Distinct auth patterns by module.
- Operational gotchas for ngrok and OAuth install, derived from the samples.

These additions sit alongside the skill's notes on contradictions and drift in the samples and docs.